A validation error when creating or updating a coordinator in Claude Managed Agents (beta) can come from nested delegation. Teams have a single tier: a coordinator delegates to its roster, and roster members cannot be coordinators themselves. A nested setup is rejected at save time and is never quietly collapsed into one level. The trigger is a roster member that has its own `multiagent` field, and both the `multiagent_20261001` type and the older `coordinator` type count.